**Q: External sharing is switched off for our whole organization, so I believed no Claude artifact could go outside by link. But one has. How?**

The organization-wide setting allows per-artifact exceptions. An organization admin can allow one artifact to be shared outside the organization by link while the organization-wide external sharing setting is off, and an admin can also revoke that permission.

The Compliance API activity feed records both actions under a single type, `claude_artifact_external_sharing_permission_updated`, so an event can mean either that the permission was granted or that it was withdrawn. To check whether an admin made such an exception, filter for it:

```
GET /v1/compliance/activities?activity_types[]=claude_artifact_external_sharing_permission_updated
```